**Credentials for changing Claude's Slack settings with Terraform**

Applying a change to Claude's Slack settings through Anthropic's Terraform provider takes two scopes on one key. The baseline is `read:claude_tag`, and applying changes adds `write:claude_tag`. Both belong on an Enterprise Admin API key, as Claude Tag's beta API serves only Claude Enterprise organizations. To hand the key to the provider, put it in the environment variable `ANTHROPIC_API_KEY`.